**Hooking into background session alerts**

To react to the notifications that Claude Code's agent view (research preview, `claude agents`) sends about local background sessions while it is open, look for two types: `agent_needs_input` and `agent_completed`. Both come through the `Notification` hook. Delivery follows the channel that your other Claude Code notifications already use, which is the one chosen in the `preferredNotifChannel` setting.